**The conclusion of System Prompt Design Patterns**

System Prompt Design Patterns, the system prompt guide in the plugin-dev plugin's agent-development skill, concludes that effective agent system prompts have five qualities:

- **Specific**: clear about what and how
- **Structured**: organized with clear sections
- **Complete**: covering normal and edge cases
- **Actionable**: providing concrete steps
- **Testable**: defining measurable standards

It advises using its patterns as templates, customizing them for a domain and iterating based on how the agent performs.